A test script in Ben's repository shells out to `claude -p`, and he wants it to work inside Claude Code cloud sessions on his company's servers.

His administrator can allow it on the self-hosted runner, the process that executes sessions in a self-hosted environment (public beta on Team and Enterprise plans). `--nested-model-access [bool]` lets commands in a session run `claude -p` and call the model as the session's owner. It is off by default, pairs with `SELF_HOSTED_RUNNER_NESTED_MODEL_ACCESS`, requires Claude Code v2.1.327 or later, and needs `--nested-model-allow`, the list of permitted model IDs.

```bash
claude self-hosted-runner \
  --environment-secret-file /etc/runner/secret \
  --nested-model-access true \
  --nested-model-allow "<model-id>"
```

These calls can bill usage credits without asking, and they stay out of the session's record. To keep people's access apart, the administrator runs their sessions as separate Unix users.